**Seven headings for each shared entry**

Seven headings organize the README of an entry, that is, one Claude Code setup, skill or demo shared by Anthropic DevRel on GitHub. A reader first gets a sentence or two explaining what the item is and the reason for sharing it. After that come "What this shows", "Demo", "How it was built", "Run it", "Notes / limitations", "Dependencies" and "Third-party notices". This outline is set by `_template/README.md`, the entry template of the anthropics/claude-code-playground repository.